**Three kinds of request compared: the Tella connector for Claude**

The Tella connector lets a user work on Tella videos by chatting with Claude. Three of its features differ in what they act on: one removes material from a video, one adds to it, and one arranges the library around it.

| Feature | What it acts on | What it does |
|---|---|---|
| Edit by transcript | The spoken content of a recording | Removes a section |
| Auto-polish | The look and sound of a video | Adds visual and audio elements |
| Organize your library | The collection of videos | Searches and manages |

**Removing.** With transcript editing, the user points to a passage by what was said. Tella's marketplace listing gives the request "cut the part where I talk about pricing" and states that Claude finds and removes that part.

**Adding.** Claude can apply what the listing terms Tella's signature polish. On the visual side this means automatic zooms, layouts for camera and screen, backgrounds, blurs, highlights and overlays. On the audio side, Claude can add background music and sound effects.

**Arranging.** Library work covers searching videos and managing playlists, tags, chapters and thumbnails. The connector's tools for playlists include `create_playlist`, `delete_playlist`, `add_video_to_playlist`, `create_playlist_group` and `delete_playlist_group`. For tags there are `create_tag`, `delete_tag` and `add_video_tag`. Related creation and sharing tools include `create_video`, `create_source`, `add_library_item` and `add_collaborator_to_video`.